**Q: I keep hearing about MCP and want to build something with it. Someone told me the Claude Academy Vertex AI course only shows how to define tools. Is there anything on the client side?**

The client side is covered too. MCP stands for Model Context Protocol, and the Claude Academy course "Claude with Google Cloud's Vertex AI" has a module with that name. Besides defining tools with MCP, it has lessons on MCP clients, the server inspector and implementing a client. It also teaches defining resources and accessing them, then defining prompts and using prompts in the client. An MCP review lesson and a quiz on Model Context Protocol finish the module.